Autocomplete offers a wall of similar class names to a volunteer building an orchestra's sheet-music lending app. His Java code looks up whether the cello parts are on the shelf, and he wants to pass that answer to the Claude agent that asked.

Returning a custom tool result (the output of a function your code runs) to a Claude Managed Agents session takes two imports from the Anthropic Java SDK. Both live in the beta package `com.anthropic.models.beta.sessions.events`:

```java
import com.anthropic.models.beta.sessions.events.BetaManagedAgentsUserCustomToolResultEventParams;
import com.anthropic.models.beta.sessions.events.EventSendParams;
```

The first class builds the result from `.customToolUseId(...)`, the id of the `agent.custom_tool_use` event, and `.addTextContent(...)`. The second wraps it through `.addEvent(...)` for `client.beta().sessions().events().send(session.id(), ...)`. Before the lookup runs, the request's `evaluated_permission` needs a look: an `ask` gets confirmed first, and a `deny` is never run or answered.